The policy-monitor skill belongs to the ai-governance-legal plugin in Anthropic's claude-for-legal GitHub repository. Its job is to keep a company's AI policy current with what the company actually does. It works in two ways. One is a weekly sweep of saved AI impact assessments (AIAs), triage results and vendor reviews, looking for policy drift, meaning places where practice has moved and the policy has not. The other is a direct query, in which a user describes a proposed new AI practice and asks what it means for the policy.